A recipe-plugin vendor's support agent lists a page's controls for Claude as loose words: "some links, a search box, a button". Nothing in that description lets a later step point at one specific control.

Claude Platform's browser use tool (`browser_toolset_20260801`) handles this with the `read_page` member tool. When a call arrives, for example with input `{"filter": "interactive"}`, the executor (the application code that drives the browser and produces tool results) returns text in which every element carries a reference:

```text
link "Documentation" [ref_1]
link "Getting started" [ref_2]
textbox "Search docs" [ref_3]
button "Search" [ref_4]
link "Pricing" [ref_5]
```

Each line here pairs an element's kind and label with a bracketed reference. The text goes into a `text` block of the `tool_result`, which also carries the `tool_use_id` and `"toolset_name": "browser"`. Claude can then act on those references.